**Two fields with the same ID after a delete**

While reviewing a colleague's pull request, a tech lead notices that the reply to deleting a Claude project document names the document twice, and the new code logs the shorter field. She asks which one should be used. In the Claude Compliance API's `DocumentDeleteResponse` object, the response for deleting a project document, the `id` field is deprecated and `claude_project_document_id` should be used instead.

The two fields always have the same value, so switching changes nothing in what gets logged. With the parsed response in `resp`, the fix is one line:

```python
# before: deprecated field
deleted = resp["id"]

# after
deleted = resp["claude_project_document_id"]
```

The deprecation is marked on `id` in the delete response specifically.